**Q: Someone sent me a link to a Claude skill and I've never installed one. Where does it actually go?**

Anthropic's "The Complete Guide to Building Skills for Claude" describes the distribution model as of January 2026. A skill comes as a folder, and an individual user gets it in these steps:

1. Download the skill folder.
2. Zip the folder, if needed.
3. Upload it to Claude.ai via Settings > Capabilities > Skills.

Claude Code users have another route, which is to place the skill in the Claude Code skills directory. The guide labels all of this the current model for January 2026, so it reflects how installation worked at that date.